A product might use the Messages API for one feature and Managed Agents for another, with an Anthropic SDK running the developer's tools in both. That plan needs a platform where the SDK tool runner is supported under each API. Of the seven platforms that support the tool runner, two list both: the Claude API and Claude Platform on AWS. Every model is covered there, the status is beta for both APIs, and the Managed Agents side uses the session tool runner in Python, TypeScript or Go.